Monday morning brings three complaints to a help desk technician. One accountant cannot find Claude in Office at all, another sees it fail to connect, and a third seems to be running on old settings. The firm deployed the add-in against its own cloud, and the technician needs a place to start.

All three symptoms match what one command in the claude-for-msft-365-install plugin is for. The plugin comes from Anthropic's anthropics/financial-services repository, and the command is run inside the session:

```
/claude-for-msft-365-install:debug
```

It diagnoses deployment issues with the Claude Office add-in. The issues named for it are stale config, connect failures and a missing add-in. If the complaint were instead that chat history looks missing, the command to consult would be `/claude-for-msft-365-install:export-data`.